**Recognizing the end of a programmatic tool calling workflow**

Once a script from a model such as `claude-opus-5-6` has received every tool result and finished, the Claude API's last response closes the turn:

```json
"stop_reason": "end_turn"
```

In programmatic tool calling, which lets that script call your tools and requires code execution `code_execution_20260120` or newer, the response content ends with the written answer in a `text` block. Ahead of the answer sits a report on the run, linked by `tool_use_id` to the `server_tool_use` block that held the code, for example `srvtoolu_abc123`. The type of that report block is `code_execution_tool_result`.